"Build good habits for working with AI" is a section of the Claude Academy course AI Fluency for Scientists (beta). It teaches seven habits that apply to any task and any AI tool. Its premise is that how you work with an AI affects the result as much as what you ask for. The habits bring better results while the thinking and the decisions stay with the scientist.